**Q: I've run MCP servers for a while. Am I right that the 2026-07-28 spec lets me put one on serverless infrastructure?**

Yes. The stateless core of MCP 2026-07-28, released on July 28, 2026, moves the Model Context Protocol (MCP) from a bidirectional stateful protocol to a request/response model. As a result, MCP servers can deploy on serverless and edge infrastructure. Anthropic says the change simplifies the experience of building MCP servers for Claude and of scaling their usage as they grow in adoption. When Anthropic announced the release, it said that support for the spec was being rolled out across Claude products.